**User activity for one specific day: what parameter and format?**

*`GET /v1/organizations/analytics/users`. One day only. Param?*

Pass `date`, an optional query parameter on the Claude API's List User Activity endpoint. Its value is a UTC date written as YYYY-MM-DD, and the earliest day it accepts is 2026-01-01.

```
GET /v1/organizations/analytics/users?date=2026-03-04
```

Because the date is in UTC, the day reported is the UTC day rather than your local calendar day. Don't send `date` alongside `starting_date`, the parameter that begins a multi-day range: a request uses one or the other, not both. The endpoint requires a Claude Enterprise plan and an API key with the `read:analytics` scope.